A shell script for a community-theater newsletter drafter has grown a home-made timer. Its author saves a Claude API token from her `ant` CLI login into a variable, notes the time, and tries to guess when the token has gone stale so that she can fetch another.

The `ant` CLI already makes that check. `ant auth print-credentials --access-token` prints the active profile's access token, and if the token is expired or near expiry, the command refreshes it first. She can delete the timer and run the command at the moment of each request, inside the `curl` header option:

```bash
-H "Authorization: Bearer $(ant auth print-credentials --access-token)"
```

The shell runs the inner command each time the `curl` line executes, so the expiry check happens on every call. This applies to `ant auth login` credentials; in CI, Claude API calls should use Workload Identity Federation.